Editing files with Claude Code has started to feel sluggish for Daniel, a data analyst whose team plugin runs several automatic checks on every write. He wants to know how to trim the overhead without dropping the checks.

These checks are hooks, scripts or prompts that fire on Claude Code events, and the hook-development skill in the plugin-dev plugin lists four ways to optimize them. First, use command hooks, which execute bash commands, for quick deterministic checks. Second, use prompt hooks, which rely on LLM-driven decisions, for complex reasoning. Third, cache validation results in temp files. Fourth, minimize I/O in hot paths.

For Daniel, that means a simple filename test belongs in a command hook rather than a prompt hook, validation results can be cached in a temp file, and checks that run on every write should keep their I/O to a minimum.